**Q: What do I need set up before connecting an MCP server through the Claude Code CLI? I don't have a real project yet.**

Two things. First, Claude Code has to be installed and authenticated. Second, you need a terminal open in a project directory.

Not having a real project is fine, because any directory will do, even an empty one. You can make a fresh folder, open a terminal there, and go straight to registering a Model Context Protocol (MCP) server, the component that supplies Claude Code with tools beyond its built-in ones. Keep in mind that by default `claude mcp add` registers the server only for you and only for the current project, so it won't be active when you start Claude Code in a different one.